On the same Monday, a newsroom's systems administrator gets two notes: a reporter has been promoted and needs a different level of responsibility in the paper's Claude organization, and a freelancer's contract has ended.

In the Claude API beta reference, both changes go to one path, and the HTTP method tells them apart:

```
POST   /v1/organizations/users/{user_id}
DELETE /v1/organizations/users/{user_id}
```

The `POST` form is Update User, which updates a member's organization role. The administrator sends it with the reporter's user ID in place of `{user_id}`. The `DELETE` form is Remove User, which removes a member from the organization, and she sends that one with the freelancer's user ID. Because the two URLs have the same shape, she checks the method and the ID before running each request.